Long-running, asynchronous, stateful agent work requires something to run the loop, execute tools and provide a place for the work to happen. One route is the Messages API, where developers write their own loop. The other route leaves those jobs to Anthropic, which operates the loop, the tool execution and a sandboxed Linux container on its servers, while the developer supplies only the agent definition of model, prompt and tools. That hosted harness is called Claude Managed Agents, abbreviated CMA.